When its main model declines a question, a chemistry-trivia quiz builder retries with a backup model. It also lets the main model ask a second one for an opinion on tricky items. Both helper slots name a Sonnet model, and the developer is upgrading the main slot from Claude Sonnet 5.6 to Claude Opus 5.6.

The backup is a fallback and the second opinion is an advisor. Coming from Claude Sonnet 5.5 or 5.6, any Sonnet model named in either role must be replaced. The permitted fallback models for Claude Opus 5.6 are `claude-opus-5-5`, `claude-opus-5`, and `claude-opus-4-8`.

A related step covers other starting points. Code from Claude Opus 4.8, 4.7, 4.6, or Claude Sonnet 5 that uses the advisor tool must choose a supported advisor and expect the advice to come back encrypted.